**Where the authentication value goes on GitHub**

To make an API key or OAuth token available to a workflow without committing it, save it in the repository on GitHub. The path begins in Settings, continues to "Secrets and variables" and then "Actions", where the "New repository secret" button starts a new entry. Once the name and value are filled in, "Add secret" stores it. This is the procedure that the Claude Code Action setup guide describes under "Setting Up GitHub Secrets".